**How do I check that a Managed Agents webhook is genuine in Rust?**

*So I've got an endpoint receiving webhook deliveries from Claude Managed Agents, which is great, but do I need to write my own signature check and then parse the payload myself?*

The Rust SDK does both in one call, found with the other beta methods under `client.beta()`:

```rust
let event = client.beta().webhooks().verify(&body, &headers)?;
```

`verify` checks the delivery's signature and its timestamp, and what you get back is the parsed event. Here `body` is the raw body of the incoming request and `headers` are that request's headers. If you built the client with `Client::from_env()`, it takes the secret from the `ANTHROPIC_WEBHOOK_SIGNING_KEY` environment variable.